**Q: Odd one: our Cowork monitoring settings saved without complaint, and desktop sessions show up in our OpenTelemetry collector, but cloud sessions never do. If the save went through, the URL must be valid, right?**

A successful save doesn't prove that. Cowork lets you save an **OTLP endpoint** URL that fails the cloud-session requirements, and sessions on users' devices can still send events to it, while cloud sessions send nothing. Check the URL in **Organization settings > Data and privacy**. Among other rules, it must start with `https://`, omit any username or password, and use a hostname (letters a to z, digits, hyphens, dots) that resolves in public DNS only to public IP addresses. Monitoring applies to Team and Enterprise plans.